**My Gmail tools in Claude are set to Needs approval, so I'm covered even in Auto mode, aren't I?**

No. **Auto** is one of the choices for **Permission mode** in Claude's message box, and in it Claude can use a Gmail tool set to **Needs approval** without asking you, unless an automated check flags the action as risky. That check isn't a guarantee, since it can miss risky actions. Selecting **Skip all approvals** in Cowork removes even that check.

For approval of each change, select **Manual** as the permission mode. On Team and Enterprise plans, Claude can still ask before a change even in **Auto**, and an Owner or Primary Owner can limit these choices.